**What state must a Claude Managed Agents session thread be in for archiving to succeed, and what does the Python call give back?**

The thread has to be `idle`. That includes a thread waiting on `requires_action`, for instance a subagent stopped at a tool permission request, so you can archive such a thread directly.

```python
archived = client.beta.sessions.threads.archive(thread.id, session_id=session.id)
print(archived.status, archived.archived_at)
```

Pass the thread ID positionally and `session_id` as a keyword. The returned object exposes `status` and `archived_at`. A running thread must be interrupted before it can be archived. Workflow run threads follow a separate rule in this beta API: the server archives them, and your client can't while the run is open.